Who writes the agent loop, and who operates the place where it runs? The answers identify which path a developer is using to build with Claude. If the developer wrote the loop, the path is the Messages API. A loop that was provided ready-made but runs in the developer's own process points to the Claude Agent SDK. When the loop is hosted by Anthropic, the path is Claude Managed Agents.